**Is `auto` enough when a human has to sign off on every call?**

*Our Managed Agents agent uses an MCP server, and I want to see each action before it happens. I heard `auto` asks you about things, so I figured that would do.*

It won't. In Claude Managed Agents (beta), asking you is only one of the outcomes of the `auto` permission policy. The server can also deny a call or allow it, so a call can run without anyone's approval. When a person must approve each call, use `always_ask`, which holds every call until you approve it. In Python, set this on the `mcp_toolset` entry:

```python
"default_config": {"permission_policy": {"type": "always_ask"}}
```

The third policy, `always_allow`, runs calls without a check and belongs only on an MCP server that you trust.